**Choosing between `docker/` and `docker-memory/`**

A developer building a study assistant wants the agent's notes to carry over between sessions. He is comparing the two Docker demos for self-hosted Managed Agents sandboxes in anthropics/claude-quickstarts and asks what differs inside the container.

In `docker/`, each container runs `ant beta:worker run` and holds the environment key, the same credential that the host uses to poll for work.

In `docker-memory/`, the container runs `worker.py`, which uses the Python SDK's `EnvironmentWorker`. It receives only a per-session token, so the environment key never enters the container and one session cannot reach another session's work or memories. The session's memory store is mounted at `/mnt/memory/<slug>`, and edits are synced back.

Since he needs notes that persist, `docker-memory/` is the demo that fits, because it is the one of the two that adds a memory store.